**Should my dashboard add `cache_creation` on top of `cache_creation_input_tokens`?**

*Building token reporting for the Claude API. Both fields look like cache writes, and I don't want to miscount.*

Don't add them together, because one is a breakdown of the other. The `cache_creation` object in `usage` splits prompt cache writes by lifetime, and `cache_creation_input_tokens` equals the sum of its values:

```json
{
  "usage": {
    "input_tokens": 2048,
    "cache_read_input_tokens": 1800,
    "cache_creation_input_tokens": 248,
    "output_tokens": 503,
    "cache_creation": {
      "ephemeral_5m_input_tokens": 148,
      "ephemeral_1h_input_tokens": 100
    }
  }
}
```

Here `ephemeral_5m_input_tokens` shows 148 tokens written to the 5-minute cache, and `ephemeral_1h_input_tokens` shows 100 written to the 1-hour cache. Together, 148 + 100 = 248. Report either the total or the two parts.